User profile IDs, which attribute Claude requests to your end customers, come with two sending rules on Amazon Bedrock and Claude Models on Google Cloud (Google managed). Send only the IDs of profiles you created. Send them only from the AWS accounts and Google Cloud projects you linked to the organization holding those profiles. Both rules matter because a successful response there doesn't confirm that an ID is one of yours.